**Briefing: the `scribe` skill in the Zoom plugin**

The partner-built Zoom plugin, in the GitHub repository anthropics/knowledge-work-plugins, is a Claude plugin for planning, building and debugging Zoom integrations. Its `scribe` skill is background reference for Zoom AI Services Scribe, which turns uploaded or stored media into text.

*Scenarios.* The skill lists five high-level uses for Scribe:

1. transcribing a clip on demand
2. batch transcription of stored archives
3. webhook-driven ETL (extract, transform, load) pipelines
4. re-transcribing Zoom recordings that have been exported
5. offline compliance or QA (quality assurance) workflows

In the third of these, webhooks drive the pipeline, and the transcripts are written to your own database or search index. The fifth covers offline work that needs timestamps, channel separation and speaker hints.

*Chaining.* The skill points to sibling skills in the same plugin according to the need. Hardening webhook verification belongs to the `webhooks` skill. A real-time live transcript or live media belongs to `rtms`. Routing across Zoom products belongs to `general`.

*Operations.* For running and fixing an integration, the skill links a file named `RUNBOOK.md`. It describes that file as a "5-minute preflight and debugging checklist."